A drone-photography marketplace has decided that its services should call Claude with the company's Microsoft identities. Each team has already installed an Anthropic SDK, and the platform engineer asks whether anything else belongs in the builds.

Yes. Microsoft Entra ID authentication for Claude in Microsoft Foundry needs the Azure Identity library on top of the Anthropic SDK in Python, TypeScript, Go, Java, and Rust:

```bash
# Python
pip install azure-identity

# TypeScript
npm install @azure/identity

# Go
go get github.com/Azure/azure-sdk-for-go/sdk/azidentity

# Rust
cargo add anyhow azure_core azure_identity
```

The Rust line brings in `anyhow` as well. Java teams add `com.azure:azure-identity` to their Gradle or Maven build, at the latest version on Maven Central. Ruby follows another path: the client receives a token provider, and Anthropic's example provider gets its tokens from the Azure CLI.